At a small architecture studio, the Monday status update was sent twice one week and not at all the next, because two designers and the studio's AI agent each assumed someone else had it. Claude Academy recommends that a human-agent team write a roster, with its agents included. A roster lists every recurring job and gives each job exactly one owner. The agent can do the first draft: the studio's lead asks it to propose the list of jobs from whatever it can read. The decision stays with people, who review the proposal and settle who owns what. Once the roster exists, the status update has a single name beside it, whether that name belongs to a designer or to the agent.